**Q: I've got a Claude Code agent that I never want running in the foreground. Can I make that permanent, and how do I stop background agents when I need to?**

Claude Code 2.1.49 added support for this in agent definitions. An agent whose definition includes the following setting always runs as a background task:

```
background: true
```

To stop background agents, the same release added the Ctrl+F keybinding, which kills background agents and uses a two-press confirmation.

Version 2.1.49 made one related configuration change for plugin authors: plugins can ship a `settings.json` file for default configuration.